Between centrifuge spins, a postdoc has gaps of five or ten minutes and no appetite for an hour-long lecture video. She would like to learn to use Claude properly but can only do it in those gaps. The Claude Academy course AI Fluency for Scientists (beta) fits that schedule, because a single lesson runs between 2 and 7 minutes. She should keep Claude open while she studies: most of the lessons are hands-on exercises carried out in Claude. One of them, for example, takes 2 minutes and has her send a prompt in her course chat, read the response and reply with feedback.